`cache_creation`, inside a Claude Managed Agents (beta) session's `usage`, splits cache-creation tokens by cache lifetime into `ephemeral_5m_input_tokens` and `ephemeral_1h_input_tokens`. Three sibling fields hold the other token counts. `cache_read_input_tokens` counts tokens read from the prompt cache, `input_tokens` counts only uncached input across all model calls, and `output_tokens` is the total output across all model calls.

```json
{
  "input_tokens": 5000,
  "output_tokens": 3200,
  "cache_read_input_tokens": 20000,
  "cache_creation": {
    "ephemeral_5m_input_tokens": 2000,
    "ephemeral_1h_input_tokens": 0
  }
}
```